**Annotated trace: four links pasted into one Claude API request with web fetch**

A student pastes four addresses into a user message and asks for a comparison. The request uses `claude-opus-5-6` with the `web_fetch_20250910` tool. Suppose that a fetch is attempted for each address.

**Link 1, a conference paper.** The fetch succeeds:

```json
{
  "type": "web_fetch_result",
  "url": "https://example.com/paper.pdf",
  "content": {
    "type": "document",
    "source": {
      "type": "base64",
      "media_type": "application/pdf",
      "data": "JVBERi0xLjQKJcOkw7zDtsOfCjIgMCBvYmo..."
    }
  },
  "retrieved_at": "2025-08-25T10:30:02Z"
}
```

This object is the `content` of a `web_fetch_tool_result` block. It records the address, wraps the file in a `document` block, and gives the retrieval time. PDFs arrive base64-encoded in `data`.

**Link 2, an `ftp://` mirror.** Only HTTP(S) schemes are accepted, so the code is `invalid_tool_input`. A malformed URL produces the same code.

**Link 3, a 310-character share link.** The maximum length is 250 characters, so the code is `url_too_long`.

**Link 4, a very long PDF thesis.** It would push the request past the PDF page or size limits, so the code is `content_too_large`. PDFs and images already in the conversation count toward those limits. The same code can appear when content other than text, HTML, or PDF does not fit in the context window. A type that the tool does not support yields `unsupported_content_type`, but the supported set (text, HTML, PDF) can grow without notice, so that error should not serve as a block.

The HTTP status for the whole response is 200. Each failure is a `web_fetch_tool_result` block whose content has `"type": "web_fetch_tool_result_error"` and an `error_code`, and the turn continues after Claude receives it.